Nadia's OAuth 2.0 server insists that incoming tokens be addressed to it, and she needs to know what address Claude's identity tokens will carry. In a Claude Tag authorization server connection, that audience depends on how she fills in the **Issuer URL** field.

If she enters her server's issuer identifier there, for example `https://auth.example.com`, that value becomes the audience. It must be an HTTPS URL on the same host as the token endpoint.

If her server requires the token endpoint URL as the audience, she leaves **Issuer URL** empty. The audience is then the token endpoint address as the console stores it: the host lowercased, a bare trailing slash dropped, and the rest kept as entered. An endpoint typed as `https://Auth.example.com/oauth2/token` yields `https://auth.example.com/oauth2/token`.

In both cases Nadia should copy the console's **Audience** row into her verifier instead of typing it.